A grant-finding service for small theatres runs its own scraper to pull funders' pages into prompts, and the scraper keeps breaking.

The web fetch tool (`web_fetch` on `/v1/messages`) fits: the fetched content comes back in the Claude Messages API response. It is eligible for zero data retention (ZDR), in both the Legacy and the beta EFS form, but not for HIPAA readiness. With `web_fetch_20260209` or a later version, ZDR eligibility holds only when dynamic filtering, which relies on code execution, is off. This field on the tool turns it off:

```json
"allowed_callers": ["direct"]
```

Eligibility with Anthropic doesn't govern the sites being read. Their publishers might retain request data, such as the fetched URLs and request metadata, under their own policies, so a funder could keep a record of which of its pages were requested.